Working with a user's meetings from inside Claude is covered by six tools: `search_meetings`, `get_meeting`, `get_meeting_by_calendar_id`, `get_upcoming_meeting`, `list_upcoming_meetings` and `list_meeting_series`. Two similar names should be kept apart, since `get_upcoming_meeting` is singular and `list_upcoming_meetings` is plural. This group belongs to the Wispr Flow integration in the Claude marketplace, which brings meetings captured in Wispr Flow into Claude.